**What a SEP author edits after acceptance**

Noor's proposal to retire a Model Context Protocol (MCP) capability has just been accepted. She assumes that a maintainer will update the specification and starts on other work. Her sponsor messages to say that nothing can be finalized yet.

The MCP feature lifecycle policy assigns the edits to the author of the deprecation Specification Enhancement Proposal (SEP). Noor changes the draft specification in the SEP's pull request:

- Add a `@deprecated` JSDoc tag to the feature's entry in `schema.ts`, referencing the SEP and the revision in which the deprecation takes effect.
- Add a deprecation notice with the same information to the feature's specification prose.
- Record the deprecation under the "Deprecated" heading in that revision's `changelog.mdx`.
- List the feature in the deprecated registry.

The sponsor verifies these edits before setting `final`.